Someone who wants to browse the whole catalog of Claude Academy's learning material can do it from a single page. That page lists 331 resources, covering every use case, every tutorial and every course, including courses such as "Claude 101" and "Building with the Claude API". The page is titled "All resources", and its address is academy.claude.com/all.